**Give the scan loop its own timeout**

About 1–2 minutes is enough for most plugin content scans, but the Claude Enterprise Plugins API sets no upper bound, so a loop without a deadline could hold a CI job indefinitely. Choose a limit yourself; 15 minutes is one example. Inside that window, check at 30-second intervals and exit once `content_scan.status` moves off `processing`. Skip the loop if `content_scan` is `null`. Each check is a read of the version through this endpoint:

```
GET /v1/organizations/plugins/{plugin_id}/versions/{version}
```